# Decision guide: inline or predefined agents in Claude Managed Agents

In the beta Agents API of Claude Managed Agents, the `subagents` setting (spawning session threads) and the `workflows` setting (starting workflow runs, each following a plan that the agent writes) each have optional `inline_agents` and `predefined_agents` fields when enabled. Predefined agents are saved agents named in a list. Inline agents are defined on the spot and are not saved.

**If the agent should define its own helpers,** leave `inline_agents` unset, since it defaults to enabled in both settings. Under `subagents` it lets the agent define inline agents as it spawns session threads. Under `workflows` it lets a run's plan define them.

**If only saved agents should run,** disable `inline_agents` and fill in the list. Both settings enforce the same condition: once `inline_agents` is disabled, that setting's `predefined_agents` must name at least one agent.

**If no saved agents are needed,** omit `predefined_agents`. The default is null in each setting, and sending an empty list has the same meaning of no predefined agents.

**If many saved agents are needed,** count them first. The subagents list, which holds the agents that can be spawned as session threads, takes at most 20. The workflows list, which holds the agents that a run's plan can use, also takes at most 20.

**If both settings are enabled,** fill each list on its own. An agent in `subagents.predefined_agents` is not added to `workflows.predefined_agents`, nor the other way around. For example, disabling `inline_agents` under `workflows` requires an entry in the workflows list even when the subagents list already names several agents.